# Runbook review: upgrade and rollback plan for a deployment with grants

A team runs self-hosted Claude Managed Agents with workload authorization grants (WAG, beta), which get each agent an OAuth access token from an authorization server through a `wag` vault credential. The rollback target also has grants. Their draft:

```text
1. Install the new release.
2. To roll back, list wag credentials as the on-call developer.
3. Restore the backup and start the old release with its files unchanged.
4. If an error says to delete a credential, delete it.
5. Done once sessions start.
```

**Line 1.** A step is missing ahead of it. Read the new release's `CHANGELOG.md` for grant changes, and tell every authorization server's administrator about them before upgrading.

**Line 2.** The caller must be able to read every vault, so use one such as an `admin`. Save the API's record of each active `wag` credential before rolling back. The runbook should also point to the full procedure, which is in the documentation in the archive of the release being left.

**Line 3.** Unchanged files are a risk. They can revive access that the team removed, and an earlier signing key. Since the holder of the signing key can sign as any agent, this matters. Apply those changes to the files again, then start the old release.

**Line 4.** Reverse this instruction. Each recorded credential and its vault stay where they are, whatever the error advises.

**Line 5.** Sessions starting doesn't finish the job. Following a restore, every deletion made after the backup must be repeated. Any agent whose access the team had stopped must be stopped a second time.